One acceptance can be enough for several organizations. If you offer your customers zero data retention (ZDR) from more than one organization, and those organizations are linked in the Verification Portal, have an admin accept the terms once. The acceptance has to happen in an organization on the Claude API. HIPAA-ready organizations fall outside its reach even when linked. All the other linked organizations are included as long as they are set to **Customer use**.